An immunologist has jotted notes on her slowest chores and her wish list, but she suspects the ideas are too timid. The lesson "Come up with starting use cases for AI," in Claude Academy's AI Fluency for Scientists (beta), has Claude sharpen such notes. She opens claude.ai, starts a new chat and sends this prompt with the brackets filled in:

```
I'm a [your role] and my work focuses on [your research area]. I'm deciding what I want to use AI for. Here are my notes.

What takes too long: [what takes too long]
What I would do instead: [what you would do instead]
What I want to keep doing myself: [what you want to keep]

Advise me on how AI can best help me in my work. Think ambitiously, and push my thinking forward.
```

She should write the notes herself before she opens Claude.